A nonprofit's operations coordinator remembers that a colleague drew the volunteer sign-up process months ago and that someone left a question on it, but she is in the middle of a conversation with Claude and would rather not switch windows to hunt for it. Her organization keeps such boards in Whimsical, and the Whimsical plugin for Claude reaches into that workspace. It lets users search their Whimsical workspace, read existing boards and docs, make changes, and respond to comments without leaving their conversation with Claude. She can ask Claude to find the sign-up board, read what it shows, update an outdated step, and reply to the waiting comment. The plugin's tool list includes `search`, `fetch`, `edit_board` and `get_comments`.